# How to download the files of a Managed Agents session in Go

This procedure copies a Claude Managed Agents session's files to local disk with the Anthropic Go SDK. Managed Agents is a beta feature, and the listing call carries its beta value.

1. Create an output directory for the session with `os.MkdirAll`.
2. List with `client.Beta.Files.ListAutoPaging`, an auto-paginating iterator. Set `ScopeID` to the session ID and put `anthropic.AnthropicBetaManagedAgents2026_04_01` in `Betas`.
3. Pass over any entry whose `Downloadable` field is false, since a download attempt on it ends in a 400 error.
4. Fetch the content with `client.Files.Download`. This method sits on `client.Files`, without the `Beta` segment that the listing uses.
5. Read the response body, close it, and write the bytes under the file ID. The `Filename` value was picked by the agent or the uploader, so it does not serve as the local path.
6. Check `files.Err()` once the loop has ended.

```go
outDir := filepath.Join("session_files", session.ID)
if err := os.MkdirAll(outDir, 0o755); err != nil {
    panic(err)
}
files := client.Beta.Files.ListAutoPaging(ctx, anthropic.BetaFileListParams{
    ScopeID: anthropic.String(session.ID),
    Betas:   []anthropic.AnthropicBeta{anthropic.AnthropicBetaManagedAgents2026_04_01},
})
for files.Next() {
    f := files.Current()
    if !f.Downloadable {
        continue
    }
    resp, err := client.Files.Download(ctx, f.ID, anthropic.FileDownloadParams{})
    if err != nil {
        panic(err)
    }
    data, err := io.ReadAll(resp.Body)
    resp.Body.Close()
    if err != nil {
        panic(err)
    }
    if err := os.WriteFile(filepath.Join(outDir, f.ID), data, 0o644); err != nil {
        panic(err)
    }
    fmt.Printf("%s %q\n", f.ID, f.Filename)
}
if err := files.Err(); err != nil {
    panic(err)
}
```

The printed line pairs each ID with its original filename, which lets a reader match the saved files to their names.